Out of habit, Chen puts helper programs in a folder named `bin`. He is now building a plugin with a log-checking executable, and his Owner will distribute it to the whole company through **Organization settings** on claude.ai.

For a plugin distributed this way, the executable belongs somewhere other than a top-level `bin/` directory. By default, claude.ai rejects a plugin that has one, both on marketplace sync from a repository and on direct upload.

Chen keeps the program in another directory, such as `scripts/`, and refers to it from the plugin's skills, hooks, or MCP server configs with this pattern:

```
${CLAUDE_PLUGIN_ROOT}/scripts/<name>
```

Here `<name>` is the executable's file name. He also makes sure no top-level `bin/` directory remains in the plugin before committing it.